**Q: A login error is a tech problem, so the Claude Cookbook router would send an "invalid password" ticket to the technical team, correct?**

In the published sample output it went to `account` instead. The Python routing example in the "Basic workflows" recipe (December 19, 2024) tested an urgent ticket from a user who had been getting an "invalid password" error for an hour and had a report due by end of day. The options were billing, technical, account and product. The recorded reasoning granted that technical aspects might be involved but judged that the primary concern was restoring account access. It added that account specialists were best equipped for password resets, verification and access restoration. That outcome is one recorded run of a sample implementation that is not production code.